Four digits, the last four, are enough to identify a payment card, according to Anthropic's small-business plugin, and nothing beyond them is ever needed. For that reason no output may carry a full card number, a CVV security code or an expiry date. The plugin records this position in its shared personal-data file, `small-business/shared/personal-data.md`, in the GitHub repository anthropics/knowledge-work-plugins.